**Q: I understand that ordinary API keys are limited, but surely an Admin API key can still edit or remove a telemetry destination in the Claude Console?**

No, Admin API keys fall under the same limit. Anthropic's Claude changelog entry of December 16, 2026 states: "API keys, including Admin API keys, can view and test telemetry destinations but can’t change them." With either kind of key, viewing and testing are the only two operations available, and adding, changing and deleting are all ruled out. To edit or remove a destination, use OpenTelemetry settings in the Console, sign in to the ant CLI (a command-line tool) as an admin, or use a service account's `org:admin` token.